Stopping the tunnel client first and removing containers second is the order for taking down a Docker Compose install of a Claude Enterprise MCP tunnel. In the deployment directory, that is `docker compose stop tunnel-client && docker compose down`. Other projects from that directory, listed by `docker compose ls -a`, each need their own run, and the project flag must appear twice:

```bash
docker compose -p <name> stop tunnel-client && docker compose -p <name> down
```